**Exit code for `Claude Code could not save`**

When a non-interactive `claude -p` run in Claude Code can't save everything because the disk is full or the quota is used up, the exit code depends on the run:

* Output format is text or `json`: exit code 1.
* The message names `output sent to a file`: exit code 1.
* Any other `stream-json` run: the usual exit code is kept.

The `Claude Code could not save` line goes to stderr.